Bedrock's model list for the browser and computer use SDK toolsets can be worked out by subtraction. Take the 14 models that the Claude API lists for these beta Python and TypeScript classes and remove Claude Fable 5.2, Claude Mythos 5.2, Claude Opus 5.6 and Claude Sonnet 5.6. Amazon Bedrock supports the remaining 10 through the Messages API: Claude Fable 5.1 and 5, Claude Mythos 5.1 and 5, Claude Opus 5.5, 5 and 4.8, Claude Sonnet 5.5 and 5, and Claude Haiku 5.5.